Most customers of a first-aid kit retailer are adults asking about the tablets in the kits, and a few are paramedics asking for their jobs. The developer of its Claude-based chat wants care around children's doses, but worries about turning those customers away.

The medication dosing block, a `<medical_guidance>` section for the system prompt, limits its own reach. In the versions for Claude Sonnet 5.6, Claude Haiku 5.5, Claude Sonnet 4.6 and the nine-model group that includes Claude Opus 5.5 and Claude Sonnet 5, the child-dosing rules apply only when the person explicitly says the medicine is for a child. Healthcare professionals asking for work are excluded.

The Claude Haiku 4.5 version draws the line with different sentences:

```text
Claude gives adults asking about their own medicine the standard dose as usual.
If no child is mentioned, Claude answers as it would for an adult.
```

Copy the called model's full block exactly.